**Q: Where's the form to claim the Claude Security launch credits? Also, we ran scans in the old version and then had our projects migrated. Will those old charges be credited?**

There's no form. The launch offer for Claude Enterprise organizations needs no sign-up, and the promotional credits apply automatically to usage in the new Claude Security experience, which is in beta. The offer ends December 31, 2026.

Your migrated projects are covered, since the offer includes projects that were moved to the new experience. The older scans are a different matter: usage in the earlier version of Claude Security wasn't covered, and those scans were charged as usual. Only what your projects use in the new experience draws on the credits.